A museum group has several teams on one Claude Enterprise tenant. The developer behind its audio-guide generator wants a record of events for that team alone and worries that switching one on will change things for the ticketing and gift-shop teams.

The audio-guide team works in a linked Claude Console organization, meaning a workload organization beneath the tenant's parent organization, which centralizes identity, SSO, and SCIM. Once that linked organization accepts the Enterprise Frontier Safeguards (EFS) and Enterprise Data Controls terms, its Compliance API turns on and begins recording its activity. The effect stays local: accepting the terms enables nothing for the parent or for the sibling organizations.

The team should know one consequence beforehand. It cannot switch the Compliance API off itself afterward, because Safety Cases and Access Transparency need it. A request to turn it off goes to the Anthropic account team or Anthropic support.